A user who needs an Excel workbook whose formulas actually calculate, a PowerPoint deck or a formatted document can ask for the finished file as the result of a task. If the spreadsheet or slides need more changes afterward, Claude for Excel and PowerPoint can continue the editing. The product that creates these professional outputs in the first place is Claude Cowork, Anthropic's agentic tool for knowledge work on paid plans.